**New to `ant`. I asked for admin access at login, but how can I tell whether I really got it?**

Run the status command of the Anthropic CLI:

```sh
ant auth status
```

It shows what the active token carries, such as its OAuth scopes, which are the permissions attached to the token. The check is useful here because asking for a privileged scope like `org:admin` doesn't guarantee it: the server grants one only if your role has it. It also helps after editing a profile's `scope` with `ant profile set`, since that change applies only after a fresh `ant auth login`.